Traditional retrieval-augmented generation (RAG) systems typically split documents into smaller chunks so that retrieval is efficient. One way to raise RAG performance is to give every chunk relevant context first and only then embed it. This approach is called contextual embeddings, and Anthropic teaches it in the claude-cookbooks GitHub repository, in a guide titled "Retrieval Augmented Generation with Contextual Embeddings" under `capabilities/contextual-embeddings`.